The `science` product value in Claude Enterprise reporting covers the Claude Science app and now also some Claude Science plugin use. That plugin use was previously counted under `chat`, `cowork`, or `chat_cowork_unified`. The change applies to the Usage and Cost Analytics API and to the usage and cost reports of the Claude Enterprise Analytics API. Earlier usage doesn't move. If a product filter lists any of the three older values, add `science` to it.